Giving a service account the "workspace_admin" role in a workspace defined by another Terraform resource is the case that the public beta Anthropic Terraform provider documents as its example usage. The workspace ID comes from the reference `anthropic_workspace.example_workspace.id`, while the account is a literal sample string that starts with `svac_`. The block that ties these together is an `anthropic_workspace_service_account` resource.

```terraform
resource "anthropic_workspace_service_account" "example_workspace_service_account" {
  workspace_id       = anthropic_workspace.example_workspace.id
  service_account_id = "svac_01SDCCSbTxrXDpWc1phhtcfK"
  workspace_role     = "workspace_admin"
}
```